`permission_policy`, written `permissionPolicy` in Java and PHP and `PermissionPolicy` in C# and Go, sets confirmation behavior for a single built-in tool in Claude Managed Agents (beta). It belongs in that tool's entry in the `configs` array of `agent_toolset_20260401`. Depending on the policy, the tool's calls run without confirmation, require confirmation, or go to the server, which evaluates each call.